An IT consultant keeps an inventory of the software his clients add to Claude. A florist he supports wants a plugin that points her domain at her Shopify store, and he needs an exact record of the tools that it brings.

The plugin is Domain for Anything by WeInc, listed in the Claude marketplace, and it provides nine tools:

- `connect_my_domain`
- `disconnect_my_domain`
- `import_page`
- `is_my_domain_working`
- `is_this_domain_free`
- `my_domains`
- `my_websites`
- `point_my_domain`
- `publish_website`

The florist works in ordinary chat, with requests such as "Connect my domain" or "Is my domain working?". For his notes, the consultant can add that the plugin needs a WeInc account and that, according to WeInc, nothing is bought in the chat.